Understanding usage patterns and looking into issues on Claude Platform on AWS both depend on having a history of activity. You build that history in your own AWS account, where AWS CloudTrail is configured. Doing so leaves AWS and Anthropic with no access to content other than what billing and operating the service require. As for length, Anthropic advises a rolling log of 30 days or more.